**Recovering after an MCP event type is dropped or altered**

Refetch and resubscribe: that is how a client SDK reacts when a server ends a subscription because the event type was withdrawn or its schema was broken in place. In the Model Context Protocol (MCP) Events extension (SEP-3415, Final, created 2026-10-05), the SDK calls `events/list` for the current descriptor of the type and subscribes against it. Nothing about the principal's permissions changed, so handling this as an authorization failure would be wrong. For the same reason, the termination error in these cases is not `Forbidden`.